# Code review: a Python worker with a custom tool and concurrency

This patch configures an `EnvironmentWorker`, the Python SDK helper that polls a `self_hosted` Claude Managed Agents (beta) environment and runs its tool calls. The agent can call `bash` and a custom `get_order_status` tool.

```python
async with AsyncAnthropic(auth_token=environment_key) as client:
    worker = EnvironmentWorker(
        client,
        environment_id=environment_id,
        environment_key=environment_key,
        tools=lambda env: [get_order_status],
        max_concurrent_calls=4,
    )
    await worker.run()
```

**Blocking: `bash` is missing.** The `tools` factory receives the session's `AgentToolContext` and returns the tool list. The worker answers only what that list contains. Omitting the option gives the standard agent toolset, but a custom factory must name every callable tool. Import `beta_bash_tool` from `anthropic.lib.tools.agent_toolset` and write:

```python
tools=lambda env: [beta_bash_tool(env), get_order_status],
```

Also confirm that `get_order_status` is an async function decorated with `@beta_async_tool`, and that `EnvironmentWorker` comes from `anthropic.lib.environments`.

**Blocking: no signal handling.** Replace the bare `await` with a task that `SIGINT` and `SIGTERM` cancel:

```python
task = asyncio.create_task(worker.run())
loop = asyncio.get_running_loop()
for signum in (signal.SIGINT, signal.SIGTERM):
    loop.add_signal_handler(signum, task.cancel)
with contextlib.suppress(asyncio.CancelledError):
    await task
```

**Question: is the tool safe to call concurrently?** `max_concurrent_calls` caps how many of a session's tool calls run at once, and its default of 1 serializes them. At 4, calls from different session threads overlap, so both tools must tolerate that. `None` would remove the cap.

**Note: what 4 does not change.** Calls within one thread still execute one after another. The exception is a session with async tools, where the only calls serialized are those to the same built-in tool. For that rule, `write` and `edit` count as a single tool.